**A zero-byte init script in the compliance feed**

A size of 0 bytes paired with the SHA-256 digest of the empty string means that an environment had no init script (the Claude Code setup script) on that side of an update. The Claude Compliance API never stores the script text in `GET /v1/compliance/activities`; it keeps the byte size and a lowercase-hex SHA-256 of the UTF-8 bytes. Sizes are in `previous_size_bytes` and `current_size_bytes`, digests in `previous_sha256` and `current_sha256`. Together they make up the `InitScript` object, `type` `init_script`, in an `environment_updated` activity's `updates`.